Claude for Microsoft 365 gives legal teams two ways to use Claude within Microsoft's suite. Add-ins from the Microsoft Marketplace place Claude inside Word, Outlook, Excel and PowerPoint, so a lawyer can redline a contract with tracked changes and turn the analysis into a memo without leaving the app. Separately, the Microsoft 365 connector lets Claude search and analyze content in Outlook, Teams, SharePoint and OneDrive. Anthropic describes both routes in its guide for the legal industry.